**Q: Can I make my agent produce output quicker? Happy to pay extra, just want to know whether it works with any model.**

Managed Agents (beta, Claude API) has a `speed` field for this in the agent's `model` configuration object. It takes `standard`, the default, or `fast`. Choosing `fast` gives significantly faster output token generation at premium pricing.

It does not work with every model. If you pair `fast` with a model that lacks support, Create Agent (`POST /v1/agents`) rejects the invalid combination at create time, so you learn of it when making the agent. The shape is below; replace the `id` placeholder with a model that supports `fast`:

```json
{
  "name": "Triage agent",
  "model": {"id": "<model-string>", "speed": "fast"}
}
```